Consider a router that hands a conversation from one model to another partway through. If the handoff goes from Claude Fable 5.2 to Claude Opus 5, the later turns run without Claude Fable 5.2's reasoning: the API drops those thinking blocks before the model sees them, charges nothing for them, and completes the request. If the handoff starts on `claude-opus-5`, the earlier reasoning is kept, because its thinking blocks are readable by `claude-fable-5-2`.